Fatima, a primary school teacher, pads the sub-points in her lesson plan with spaces to push them to the right, and she clicks into every box of her timetable one by one. Claude Docs handles both with keys whose effect depends on where the cursor is. On a list line, Tab or Cmd+] indents the line, and Shift+Tab or Cmd+[ outdents it. On Windows, the bracket versions are Ctrl+] and Ctrl+[, and Tab and Shift+Tab work the same way. In a table, the same two keys navigate instead: Tab goes to the next cell and Shift+Tab goes to the previous cell.